**What a hosted merchant agent needs before staging a change**

To stage a price change or an inventory action, the hosted merchant agent in anthropics/commerce-agents needs provenance; the tools are `stage_price_update` and `stage_inventory_action`. A listing edit through `stage_listing_update` demands more, namely a `get_listing` read on top of provenance. Promotions go through `stage_promotion`, which adds a depth cap to the provenance requirement. `stage_campaign` asks for provenance only when it names a campaign. Each of the five is subject to guardrails, and together they form the staged writes of merchant-mcp-server.